**Q: Zoom recording ingestion, start to finish. What are the steps?**

The recording pipeline example in the Zoom plugin, a partner-built plugin in Anthropic's `knowledge-work-plugins` repository, gives four high-level steps for ingesting Zoom cloud recordings after meetings end:

1. Subscribe to recording-related webhooks, the event notifications that Zoom sends to your app. One such event is `recording.completed`.
2. When a webhook arrives, fetch the recording files through the recordings endpoints.
3. Download the files with authenticated requests, since `download_url` often requires an Authorization header.
4. Store the files in your own system, such as S3 or GCS, and track their status.

The example's title, "Recording Pipeline (Webhook -> Download -> Store)", compresses the same sequence into three words.